The classification consistency metric, used when Claude routes customer support tickets, checks whether comparable tickets keep getting classified the same way as time passes. Routing reliability depends on it. To measure it, keep a set of standardized inputs and test the model against that set periodically. The target is a consistency rate of 95 percent or higher.